**Token countdowns and per-step instructions as misread causes on Claude Sonnet 5.5**

A token countdown appended by a harness after every tool result can lead Claude Sonnet 5.5 to treat genuine messages as prompt injection, meaning malicious instructions planted in content it reads. Instructions or context added after the tool results at each step can do the same, as can letting users write in during a multistep turn. All three place text immediately after tool results, and the countdown and per-step cases may do so on every call. An occasional one-turn reminder shows up far less. Should yours trigger the reaction, reduce how often it is sent.